# Worked example: who pays for four Claude Tag requests

Claude Tag is Claude working in Slack for Team and Enterprise organizations on Anthropic's first-party service. Billing depends on where a request is written. Two sources can be charged: the organization's usage balance, which is an amount that an Owner funds, or an individual's seat. Consider four requests made on one afternoon.

**Priya tags `@Claude` in a public channel.** Channel work is charged by usage to the organization's usage balance. An Owner sets a spend limit that caps how much of the balance Claude Tag can use.

**Marco asks Claude a question in a group DM.** This also bills to the organization's usage balance. If an Owner has restricted who can use Claude, the restriction covers group DMs just as it covers channels, so Marco must be among the permitted people.

**Aiko, who has connected her Claude account, sends a one-to-one DM.** The conversation runs on Aiko's own account and bills to her seat. It works only if her seat qualifies in one of two ways:

- the seat includes Claude Code, or
- on the Enterprise plan, she has Cowork access on a **Standard** seat or a usage-based **Chat** seat.

**Tom, who has not connected a Claude account, sends a one-to-one DM.** A DM like this can bill to the organization, but only for a limited time.

Of the four, only Aiko's request lands on a personal seat. Priya's and Marco's draw from the usage balance, and Tom's can be charged to the organization while that limited period lasts.